**App permissions that the Claude Code GitHub Action relies on**

The Claude Code GitHub Action, the workflow integration that runs Claude Code in GitHub Actions, depends on three permissions of the Claude GitHub App. Each one is read and write:

* **Contents** lets Claude modify repository files.
* **Issues** lets Claude respond to issues.
* **Pull requests** lets Claude create PRs and push changes.

These three are not the whole grant. Installing the Claude GitHub App also grants further permissions, which other Claude features use.